`daily-production-report` is run overnight by Chain 3 in the Claude for Manufacturing plugin, so that the page exists before anyone asks for it. The run is built to be safe unattended: it asks nothing, it reports its own gaps, and it is idempotent. Idempotent means a re-run rewrites the same report for that production day rather than producing a second one. The scheduling trigger belongs to the host and not to the plugin, so the skill tells Claude never to tell a user the report has been scheduled.